Detecting threats and responding to potential breaches is the defensive side of cybersecurity, as distinct from probing for vulnerabilities. At Anthropic, this defensive work includes watching systems for suspicious activity, sorting through security alerts (triage) and looking into anomalies before an incident develops. The group that does it is the Detection Platform Engineering team, and Jackie Bow serves as its technical lead.